**Q: An agent's token verified fine, yet the Claude Tag gateway sample still refused the request. Which log reasons explain that?**

Three reasons in the authorization log of anthropics/claude-tag-wif-gateway-sample apply to verified tokens. `unmapped_subject` is logged with the verified subject when no config entry matches the agent. `organization_not_in_config`, also logged with the verified subject, means that your control subject and `organization_principals` entries name other organizations. `service_not_allowed` carries the subject, principal and service. That last line follows the same request's accepted line, because the token and the mapping passed before the service check failed.